**Limits of the `AskUserQuestion` tool**

`AskUserQuestion` is the tool through which Claude asks a user clarifying questions in applications built on the Claude Agent SDK, such as the TypeScript AskUserQuestion HTML previews demo. It has two limits that affect interface design. Each question can have at most 4 options, and the option labels are short strings. An interface that must collect something richer, like a slider value, a picked color or a multi-field form, should define a custom tool instead.